**Do I have to wait until someone accepts their Claude Enterprise invite and then run a second job to add them to groups?**

A second job isn't necessary. The invite itself can carry the groups through the optional `rbac_group_ids` field, a list of IDs that start with `rbac_group_`. In the Anthropic Python SDK:

```python
client = anthropic.Anthropic()

invite = client.organization.invites.create(
    email="newhire@example.com",
    role="managed",
    rbac_group_ids=["rbac_group_01UvWxYzAbCdEfGhIjKlMn"],
)
```

Assignment happens when the person accepts, not when you send the request. Check your key before running it: creating any invite through the Admin API requires `write:members`, and a non-empty `rbac_group_ids` also requires `write:rbac_groups`. This route is closed to organizations whose identity provider provisions users automatically via JIT or SCIM.